A usage total that looks too small for a multi-region deployment may simply be missing regions. If the code calls Claude in three regions and the report was requested once, two regions' workspaces are absent from the result. The fix is to repeat the read for every region in use and add the numbers together. This one-region-per-request behavior belongs to the Usage and Cost Analytics API on Claude Platform on AWS.